A recommendation to evolve Tasks, a recommendation for an Agents Extension, or documentation of how existing Model Context Protocol (MCP) primitives suffice: one of these is planned to follow a published evaluation. The evaluation asks whether Tasks needs an Agents Extension as a complement, and it rests on prototype evidence and documented use cases. Both the evaluation and its follow-up are planned outputs of the MCP Agents Interest Group.